A lawyer reviewing generated contract language can check it against defined policies and rules, and a content writer can score drafts with rubrics covering voice, tone, and format. Neither person needs to be a software developer to have a "test" for the work they produce most often. Working back and forth with Claude, they can package that check as a reusable skill that coworkers can use too. Anthropic's report on how people check Claude's work includes this test-building approach in its discernment toolkit for validating Claude's output.